A game studio on Claude Enterprise has a list of claude.ai project IDs in two shapes: some begin with `claude_proj_` and others with `chan_`. The developer writing a script to label each project with its team expects to need two separate integrations.

One is enough. The Admin API's project tag endpoints, in beta for eligible Claude Enterprise organizations, work with both kinds of project. A classic project bundles chats and has a `claude_proj_` ID. A project in the new projects experience is one ongoing conversation in which Claude coordinates related work, and its ID starts with `chan_`. Either ID goes in the same position. In the Python SDK:

```python
client = anthropic.Anthropic()

for project_id in project_ids:  # claude_proj_ and chan_ IDs
    client.beta.organization.apps.projects.tags.update(
        project_id,
        tags={"team": "research"},
    )
```

Here `team` is the tag key, which an organization owner creates in claude.ai, and `research` is its value.